The second cost comparison in "Tokenomics on AWS," the webinar Anthropic and AWS have scheduled for October 21, 2026, is aimed at builders on the Claude API. It will show a sequence applied to an existing agent. The builder first measures cost per completed task, then uses Claude Code to find and apply savings in the API application, and finally measures again so that the results before and after can be compared.